**Q: Quick check before I flip the owner setting for skills from connectors. Does anything land outside our CMEK key on Claude Enterprise?**

Yes, a cached skill list does. Skills and plugins in chat content are encrypted with your customer-managed encryption key (CMEK). Once an owner turns on skills from connectors, however, Anthropic caches each connector's list of skills, and that cache is encrypted with Anthropic's key.

The cached list holds:

- Each skill's frontmatter, such as its name and description
- The paths, sizes, and hashes of the skill's files

So a connector skill named `quarterly-report` would have its name, description, and file paths stored under Anthropic's key. Saved **Always allow** approvals for connector skills are the other exception, and they also use Anthropic's key.